**I'm pretty new to plugins and just spotted Superclock in the Claude marketplace. Am I right that it goes beyond alarms and can do timers and app time limits too?**

You are right. The Superclock plugin includes a skill named `superclock-alarms`, and its scope is wider than the name suggests. For alarms, it covers setting, changing and removing real alarms on the person's iPhone. It also covers starting and stopping timers and setting limits on time spent in apps. Two further tasks fall under the same skill: seeing and undoing changes, and sending feedback. One restriction applies to app limits. Picking the apps that a limit counts is among the things Superclock cannot do, according to the plugin's separate `superclock-cannot-do` skill.